**Q: I'm the estimator. What will I be asked to look at when the rfq-to-quote chain reaches Gate 3?**

At Gate 3, step 8 of the `rfq-to-quote` skill in Claude for Manufacturing, you confirm the model, the tolerance reading, the datum assumptions (each `inferred` datum listed by name), the operation list and the open questions the model raised. Every line stops there, repeat parts included. A line can have no model because it is a repeat part, has a current routing, or Fusion is missing. In that case you are shown the operation list it would be priced from, along with the tolerance reading. For a part named by number only, you are told which revision its routing is for and that no drawing was read.